A silent invalidator, in Claude API prompt caching, is a code pattern that changes the bytes of the prompt prefix between requests and so causes cache misses. Caching is a prefix match: the key comes from the exact rendered bytes up to each `cache_control` breakpoint, the marker that ends a cached span. Three remedies exist for a silent invalidator. The dynamic piece can move after the last breakpoint, it can be made deterministic, or it can be deleted when the prompt doesn't depend on it.